**Heard there's a debugging aid for prompt cache misses. What exactly do I send, and what comes back?**

That is cache diagnostics, launched in beta on May 13, 2026. A Messages request needed two additions: the `cache-diagnosis-2026-04-07` beta header, and `diagnostics.previous_message_id` in the body:

```json
{
  "diagnostics": {
    "previous_message_id": "<ID of the previous message>"
  }
}
```

The API then reported a `cache_miss_reason`, which explained where the prompt cache prefix, the opening part of the prompt that the cache matches on, diverged from the previous turn. The header was a required part of the request because the feature was in beta.